**`tool_use_id` on `SDKTaskNotificationMessage`**

`tool_use_id` is the field that links an `SDKTaskNotificationMessage` to the tool call behind it in the TypeScript Agent SDK. It matters when Claude Code moves a long MCP (Model Context Protocol) tool call to the background. The `tool_result` block for that call then contains only a placeholder, and the real result comes in the task notification. The field is optional on the type, so it can be `undefined`.

```typescript
function belongsTo(message: SDKTaskNotificationMessage, callId: string) {
  return message.tool_use_id === callId;
}
```